**Proving which budget a disputed request hit**

*Marketing insists a burst of Claude API calls wasn't theirs. How do I settle it with data?*

Check the `anthropic-workspace-id` header from those responses. It confirms the workspace whose usage, cost, and rate limits each request counted toward. The same ID appears as `workspace_id` in Usage and Cost Analytics API rows, so you can filter on it in Python:

```python
import anthropic

client = anthropic.Anthropic()

rows = client.beta.organization.analytics.usage.list(
    starting_at="2026-09-01T00:00:00Z",
    ending_at="2026-09-08T00:00:00Z",
    time_bucket_width="1d",
    workspace_ids=["wrkspc_01JwQvzr7rXLA5AGx3HKfFUJ"],
    group_by=["workspace_id"],
)

for row in rows:
    print(f"{row.starting_at} {row.group.workspace_id}: {row.usage.total_tokens}")
```

Default-workspace rows in this API carry that workspace's real ID too. The legacy Usage and Cost API differs: it shows `null` for the default workspace.